**Q: I administer a shared dev server, and a few teammates run Claude Code on it through Claude Desktop. Where can I see who connected?**

Read the SSH server's log on that server. Claude Desktop's SSH sessions run Claude Code on a remote machine by logging in over SSH, and the server's log is where you find out who connected.

A login from Claude Desktop looks like a login from a terminal in that log, so don't expect it to stand out from a person's ordinary `ssh` login. Two other kinds of entry can also come from Desktop: repeated failed logins while a task still runs on a machine that refuses the user's key, and connections that close before any login, which can be tests of the SSH port.